**Q: My cURL request for cost by claude.ai project seems to stop short, but a coworker's SDK script gets everything. Why?**

The report is paged, and the two tools handle that differently. For Usage and Cost Analytics API cost reports, including the beta Claude Enterprise breakdown by project and project tag, the SDK and the `ant` CLI fetch all pages on your behalf. cURL leaves paging to you. Check `has_more` in the response, and if it isn't `false`, repeat the identical request with the `page` parameter set to the `next_page` value you just received. Continue until a response returns `has_more` as `false`, at which point you have every row.